# Design note: where Claude Desktop's restriction keys stop

Several managed-configuration keys for Claude Desktop on third-party (3P) deployments switch off one specific path and leave others open. This note lists those limits for three keys.

**Screen capture.** Turning off `quickEntryScreenshotsEnabled` (since version 3.6556.1) removes screenshots of the screen and other apps' windows from Quick Entry on macOS. It then never asks for Screen Recording access, and a window mentioned with @ in a chat loses its picture. Users can still paste screenshots made with the operating system's tools, and Claude can still picture its own content. Local MCP servers and desktop extensions can capture the screen too, and they have their own keys: `isLocalDevMcpEnabled` and `isDesktopExtensionEnabled`.

**Files in other apps.** Setting `quickEntryFileSharingEnabled` (since 3.6556.1) to `false` stops Quick Entry on macOS from attaching the file open in another app's window or asking for Accessibility access. An existing grant of that permission doesn't override it, and @-mentioned windows arrive without their files. Files attached by hand and Claude's other uses of Accessibility remain.

**Built-in tools.** `disabledBuiltinTools` (since 1.2581.0) blocks tools by name or by permission rule:

```json
{
  "disabledBuiltinTools": [
    { "tool": "Read(//etc/**)" },
    { "tool": "mcp__memory" }
  ]
}
```

The `//` prefix marks a full path, whereas a relative rule reaches only a Code project folder. `mcp__memory` is memory outside Code, and `mcp__visualize__show_widget` would block chart drawing in the same way. The limits are these:

- Shell commands don't fully follow file-path rules. A denied folder is hidden from Code's shell only by Code's sandbox (`allowedWorkspaceFolders`), with the full path denied.
- `Bash(…)` rules apply only in Code and never to `PowerShell`. Command rules aren't a security boundary.
- Some plugin code and hooks keep running, and only in Code is a hook's connector call stopped.